**Worked Example: From an Email to a Deliverable in Claude for Microsoft 365**

Anthropic describes a five-step workflow for Claude for Microsoft 365, its product that places Claude inside Outlook, Word, Excel, and PowerPoint. The workflow turns an email into a finished deliverable, and context carries across each step. Consider a user who has received a brief by email and needs a model, a deck, and a review meeting.

1. **Triage email.** The user asks Claude for Outlook what needs attention. Claude triages the inbox in one prompt and drafts replies, which wait for the user to send them.
2. **Open the brief in Word.** The user opens the brief from the inbox, and the context comes with it. Pointed at the brief, Claude for Word can draft sections in the user's heading styles, populate tables in place, and keep the numbering intact.
3. **Build the model in Excel.** When asked to build the model behind the Word brief, Claude opens Excel, pulls the numbers from the document, and builds real formulas across multiple tabs.
4. **Make the PowerPoint deck.** Claude for PowerPoint builds the slides in the user's template and can generate native charts and diagrams. If part of the deck needs revision, the user selects it and Claude edits the selection.
5. **Draft the review invite.** Back in Outlook, Claude can find time across calendars and draft the invite. It does not send the invite itself. The invite opens in Outlook's native compose form and stays there until the user clicks send.